Yesterday a colleague showed how a reply from the bookshop's recommendation agent arrived piece by piece. Today the developer building the shop's typing-effect display opens an earlier, finished run, clicks a message, and cannot find that breakdown anywhere.

The colleague was using the **Deltas** view in the Claude Console session viewer for Claude Managed Agents (beta). It sits in the **Events** tab of the Inspector side panel and shows a message's event deltas. The view exists for a message that streamed while the page was open.

To get it, reverse the order of steps. Open the session from `platform.claude.com/sessions` first, leave the page open, and then prompt the agent so that its reply streams. Select that message in the Events tab, where its JSON is joined by a Deltas view. Viewer access is limited to Developers and Admins.